An engineer debugging a game-build agent sees that a shell command paused. She cannot tell whether her configuration demanded the pause or the server was undecided, so she compares agent configurations by hand.

In Claude Managed Agents, most tool-use events answer this through an `evaluation` object. Its `type` names the permission policy that produced the outcome: `always_allow`, `always_ask` or `auto`. Under `auto`, where the server evaluates each call, the object adds the server's determination as a nested `evaluated_permission` object. For `ask` and `deny` outcomes that nested object includes a `reason_code`.

A pause that her configuration required carries this `evaluation`:

```json
{"type": "always_ask"}
```

A pause from an undecided server carries this one:

```json
{"type": "auto", "evaluated_permission": {"type": "ask", "reason_code": "indeterminate"}}
```

Most events have `evaluation`, not all of them, so her debugging script should also cope with its absence.